**Making Enter add a line and Shift+Enter send**

Some people prefer Enter to start a new line in the Claude Code prompt and Shift+Enter to send the message, the reverse of the standard arrangement. Others want the line break on another key altogether. Both are changes to the keys that Claude Code itself responds to, so they belong in the Claude Code keybindings file. The two actions to map there are `chat:submit` and `chat:newline`.